**What the Slack thread shows during an analysis**

While the Claude Cookbook's Slack data analyst bot works through a turn, the thread gets one "Running analysis..." update, then a summary and any files the agent produced. The update fires on the first `agent.tool_use` event, and a flag stops it from repeating. The summary is whichever non-empty `agent.message` text block came last, since each new one replaces the previous. Posting and uploading wait until the Claude Managed Agents session emits `session.status_idle`. The Python function responsible is `relay_stream`, which the bot calls right after sending the user's message.

```python
client.beta.sessions.events.send(
    session.id,
    events=[{"type": "user.message", "content": [{"type": "text", "text": question}]}],
)
relay_stream(session.id, channel, thread_ts)
```